A production supervisor at a machining plant is setting up Claude for Manufacturing and is certain that both her ERP and her shop-floor export record local time. The comparison of one work order across the two systems says otherwise, with the timestamps an hour apart. She asks for the mismatch to be cleared because she knows her settings.

The plugin's `onboarding` skill covers this moment. Its offset self-check finds one event recorded in two systems, converts both timestamps into a single zone using the declared timezones, and compares them. When the user insists the configuration is right, the skill's instruction to Claude is: "Report the skew; do not override it." The reasoning is that the observed data is evidence and the declaration is a claim. Her declarations are recorded as she gave them, and the measured skew is flagged alongside them.